While drafting a playbook for spikes in declined card transactions, a payments engineer named Tomás asks how the diagnosis should suggest backing a change out gradually. He would prefer a worked model to a blank page.

Anthropic's On-Call Kit has one. Its README says the resolution patterns transfer beyond CI, not just the idea of failure classes, and it uses his situation as the example: a payments team's card-declines reference would carry a "proposing a ramp-down" block. The pattern for that block is worked out in `skills/triage/references/deploy-rollout.md`, so Tomás can read that file and carry the block into his `card-declines.md`.

The word "proposing" matters. In the On-Call Kit, Claude may end a diagnosis with a paste-ready flag-ramp plan, but executing it is a human act, and the kit does no auto-mitigation.